# How to create a Claude Code cloud scheduled task on the full-page form

A cloud scheduled task (formerly called a routine) is a saved Claude Code prompt with repositories and connectors that runs automatically in the cloud. The feature is in research preview on Pro, Max, Ultra, Team and Enterprise plans, so its behavior, limits and API surface may change. On Team and Enterprise plans, the **Scheduled tasks** toggle in organization settings must be on.

When you start a new task at claude.ai/code/routines, you may get a full page titled **New scheduled task** rather than a dialog. Fill it in as follows.

1. Enter a **Name**.
2. Write the prompt in **Instructions**. The same box holds the selectors for the model, the effort level (if that model offers one), the repositories and the environment.
3. Under **Select a trigger**, choose **Schedule**, **GitHub event** or **API**. Click **Add another trigger** to combine them.
   - With **Schedule**, pick a preset such as hourly, daily or weekly and type the time in your local time zone. A run set exactly on the hour, such as 9:00, can start several minutes late, so 9:07 starts closer to the time you chose.
   - With **GitHub event**, select a repository.
   - With **API**, the task gets its own HTTP endpoint. A POST carrying the token in the `Authorization: Bearer` header starts a new session and returns a session URL.
4. Check **Connectors**. Every connector you have connected is included by default, so remove those the task doesn't need.
5. Click **Create**. If the button is unavailable, hover over it to see what is still missing.

The task's detail page opens after creation. If you chose an API trigger, an **API token** dialog also opens. Copy the token before closing it, because it is displayed only once.